**We run three apps on one Zoom account, and I suspect they're all drawing on the same rate limit. Am I reading that correctly?**

You are. Zoom REST API rate limits apply per account and not per app, according to the `build-zoom-rest-api-app` skill in the partner-built Zoom plugin for Claude (anthropics/knowledge-work-plugins). All apps on the same Zoom account share the limits, so one heavy app can impact the others. In your setup, a burst of calls from one of the three apps affects the other two.

The skill's recommendation is to monitor the `X-RateLimit-Remaining` headers proactively. For 429 Too Many Requests errors, it directs readers to its Rate Limiting Strategy guide.